Five slash commands for RPG Maker projects, `/world-map`, `/trace`, `/plugin-audit`, `/explain-map` and `/bug-hunt`, ship together in a single Claude plugin. Alongside them are one skill, called rpg-maker-project, and a component that runs on the user's own computer, called Living World Lite. The plugin that bundles all of these is oasis-b's Living World Kit Lite for RPG Maker.